Studying the links that other sites point at a site, known as backlinks, involves several kinds of data: the links and their referring domains, the anchor texts they use, and overview metrics. Competitors can also be a source of backlink opportunities. Each of these appears in the Claude marketplace listing for the Ubersuggest plugin, where the tool list contains `backlink_opportunity`, `anchor_texts`, `linking_domains`, `backlinks_overview` and `backlinks`.